Four lines of Dockerfile are enough to place a TLS-intercepting forward proxy's CA certificate under `/etc/ssl/certs/` in an MCP tunnel image for Claude Enterprise:

```dockerfile
# check=skip=InvalidDefaultArgInFrom
ARG IMAGE
FROM ${IMAGE}
COPY --chmod=644 forward-proxy-ca.crt /etc/ssl/certs/forward-proxy-ca.crt
```

The file that the last line copies has to be in the same directory, which you start empty. It must be PEM, and it must include neither a private key nor any other certificate authority. Save it under the name `forward-proxy-ca.crt`.